Answering Claude's tool calls yourself, before the SDK's beta tool runner executes them, can block a call in some languages. In PHP you inspect the yielded message and push it with a `tool_result` for each call:

```php
$runner->pushMessages(['role' => 'assistant', 'content' => $message->content], ['role' => 'user', 'content' => $toolResults])
```

The tools still run if just the assistant turn is pushed. This move is called a take-over, and it needs a cap on turns. Go lacks it, while Python and C# execute the function anyway; there, put the check in the tool function and return "user declined".